Claude Code cloud sessions, cloud scheduled tasks, and Remote Control remain unavailable for a while when a Claude Enterprise organization that has Zero Data Retention for Claude Code applies the unified HIPAA configuration. The features wait until Anthropic switches Zero Data Retention off, which happens automatically and usually about an hour later. During that time the **Unified HIPAA configuration** row under **Data and privacy** gives no end time and reads **Cloud features aren't available yet**. A message that lasts a day after applying is a reason to reach the organization's Anthropic account team.